**Q:** My manager says Claude Managed Agents has its own rate limits, so our organization's spend limit and usage tier stop mattering once we move work there. True?

**A:** No, those controls stay in force. The Claude Managed Agents beta sets two endpoint limits for each organization: 300 requests per minute on create endpoints (agents, sessions, environments, and similar) and 1,200 requests per minute on read endpoints (retrieve, list, stream, and similar). Organization-level spend limits and usage-tier rate limits apply in addition to them. A workload that creates 50 sessions a minute is far below the create limit, yet it remains subject to the organization's spend limit and to the rate limits of its usage tier. Capacity planning needs to cover all four: creates, reads, spend, and tier.